An `assistant` message built from the previous response is how a Claude Messages API conversation moves forward. The application takes the response's `content`, adds it to `messages` under the `assistant` role with no changes, and then adds the next `user` message. That `content` can hold `thinking` and `tool_use` blocks, and during tool use those blocks must be returned as they came.

```json
[
  {"role": "user", "content": "Hello, Claude"},
  {"role": "assistant", "content": [{"type": "text", "text": "Hello!"}]},
  {"role": "user", "content": "Can you describe LLMs to me?"}
]
```